**Choosing a field spelling when Zoom samples and types disagree**

When code copied from a Zoom React Native Video SDK sample does not match the typed wrapper, the installed wrapper version's exact type definitions should decide the naming. That advice answers a specific inconsistency: the lowercase `username` appears in some samples and docs, whereas the camel-case `userName` is what current typed wrappers often use. The partner-built Zoom plugin, in the anthropics/knowledge-work-plugins repository, records this under "Naming inconsistency in examples" on its "Deprecated and Contradictions" troubleshooting page.